Workspace scoping is the access model of the Claude Files API. Each file belongs to the workspace in which it was uploaded, and any request made in that same workspace can reference it by `file_id`. Files are not scoped to an end user, conversation, or session. For this reason, an application should never accept file IDs from untrusted sources.